# SearchFit SEO: What the Plugin Covers

SearchFit SEO is a plugin in the Claude plugin marketplace. It is a free, AI-powered toolkit for SEO (search engine optimization), and its listing describes it as bringing professional-grade search optimization directly into Claude Code.

The listing names seven tasks that a user can do without leaving the editor:

- auditing any website for technical and on-page SEO issues
- planning content strategy
- generating JSON-LD schema markup, which is structured data
- clustering keywords by intent
- detecting broken links
- optimizing internal linking
- tracking AI visibility

The plugin ships with 11 skills that activate on their own. Three of them concern the audit and optimization of a site: SEO audit, technical SEO and on-page optimization. Two deal with links, namely broken link detection and internal linking. One handles schema markup. Four relate to content: content strategy, content briefs, keyword clustering and content translation. The remaining skill is AI visibility tracking.

Alongside the skills, SearchFit SEO has 3 autonomous agents, each defined by what it delivers. The SEO Auditor produces audit reports with scores. Full content plans come from the Content Strategist. Market opportunities are identified by the Competitor Analyzer.